A typo slipped into the setup of a library-catalogue assistant: the stored key is named `CATALOG_API_KYE`, while the agent's script looks for `CATALOG_API_KEY`. The developer searches for a way to rename it.

There is no rename. In a Claude Managed Agents vault, the credential store, four credential fields are immutable: `mcp_server_url`, `secret_name`, `token_endpoint` and `client_id`. Changing any of them means archiving the credential and creating a new one.

Archiving purges the secret and frees the key for a replacement. Since secrets are write-only and cannot be read back, the developer needs the key value in hand for the new credential:

```json
{
  "display_name": "Catalogue API key",
  "auth": {
    "type": "environment_variable",
    "secret_name": "CATALOG_API_KEY",
    "secret_value": "your-secret-here",
    "networking": { "type": "limited", "allowed_hosts": ["api.example.com"] },
    "injection_location": { "header": true, "body": false }
  }
}
```